An engineering manager at a small game studio has one free afternoon slot for team training. He wants something about Claude Code that developers can finish in a sitting, and he would like a way to see who completed it.

Claude Code in Action, a Claude Academy course on running long, hands-off Claude Code sessions, fits the slot. It has 9 lessons and takes about 1 hour. It includes 1 quiz and awards a completion badge, so the manager can ask each developer whether they earned the badge. Before booking the time, he should check that attendees already use Claude Code for single prompts and have basic familiarity with Git and the command line, because the course expects both.